**Q: My Claude Science chat is long and full of dead ends. I only want my advisor to see the final figure. Do I have to share the whole conversation?**

You don't. Claude Science lets you share a single result without sharing the chat it came from, so you can share the final figure alone. Sharing the chat is a separate option that gives teammates a view-only copy of the conversation so far, which in your case would include the dead ends. For one finished figure or table, share only that result.